**I've seen threads in Claude Managed Agents. Which endpoint lists or deletes the threads I create with the `thread` field on `/v1/messages`?**

None does. Two separate features share the word "thread". A session thread lives inside a Managed Agents session and has its own endpoints. A message thread is a beta feature found only on the Messages API, where you use it through the `thread` field of `POST /v1/messages`.

For message threads, the API offers no way to list them, read one, or delete one. You create a thread, you continue it, and it goes away by itself: it expires 5 minutes after its last request. If your application needs to display or inspect the history, read it from the copy that you keep yourself.